Claude's health features on iOS start with a question, such as "How have my runs been trending this month?" If health data access hasn't been granted, Claude requests it, and the user reviews the permission prompt and selects a preferred option. Claude then analyzes the Apple Health data and provides insights, often with charts. The features are in beta for US users on Pro, Max and Ultra plans. Claude is not a medical device and cannot provide medical guidance; users should always consult a licensed professional.